**What's a sensible way to limit retries on a streaming Claude tool runner in TypeScript? A total count?**

Count consecutive failures instead of the total. With the beta tool runner in `@anthropic-ai/sdk`, set the counter back to zero whenever a turn's `finalMessage()` succeeds, and give up at `attempt >= 2`:

```typescript
for (let attempt = 0; ; attempt++) {
  try {
    for await (const messageStream of runner) {
      for await (const event of messageStream) {
        // handle events
      }
      const message = await messageStream.finalMessage();
      attempt = 0;
      // check message.stop_reason here
    }
    break;
  } catch (err) {
    if (err instanceof Anthropic.APIError || attempt >= 2) throw err;
    runner = client.beta.messages.toolRunner({ ...runner.params });
  }
}
```

Retries here cover unparseable tool-input JSON and dropped connections. Each completed turn restores the allowance, while repeated failures in a row end the loop.